**A practice profile that outlasts updates**

Updating the plugin does not wipe out what a contracts team set up, because the configuration file survives plugin updates. That file is the team's practice profile, the document describing how the team works, and it is found here:

```
~/.claude/plugins/config/claude-for-legal/commercial-legal/CLAUDE.md
```

It is the configuration of the Commercial Counsel plugin, which Anthropic distributes as `commercial-legal` in the claude-for-legal GitHub repository.